**Our pager goes off if the hourly monitor agent hasn't started within 5 minutes of its listed time, and it keeps waking people up. Is the scheduler broken?**

A start within 9 minutes of the listed time is expected behavior, so your threshold is too tight. Claude Managed Agents (beta) jitters the execution of scheduled deployments to distribute load, by up to 15% of the interval between runs with a 9-minute cap. For an hourly deployment that works out to a start as much as 9 minutes late.

The timestamps in `upcoming_runs_at` only show the configured schedule, so don't build a downstream deadline that assumes them. Any lateness alert for an hourly deployment has to tolerate at least those 9 minutes.